**Can I send a Claude Haiku 5.5 thinking block from a different account than the one that generated it?**

You can send it, but it has an effect only if the two accounts are linked. Thinking blocks, the content blocks that carry the model's reasoning in a Messages API response, are tied to their origin on Claude Haiku 5.5: they work in the account that produced them or in an account linked to that one. If any other account includes such a block in a request, the API removes it before it reaches the model. The call doesn't fail. It succeeds, and Claude Haiku 5.5 answers without that earlier reasoning, so a successful response doesn't prove that the block was used.